**Q: Some web forms have a "choose file" field. Can the Claude API's beta browser toolset fill one, and can it aim at the field by screen position?**

It can fill one, but not by position. The `file_upload` action sets the value of a file-input element to one or more files. Its block type is `BetaBrowserFileUploadToolUseBlock`, and its input type is `BetaBrowserFileUploadInput`. The target must be an element reference, such as `"ref_7"` from a prior `read_page` or `find` result; a viewport coordinate won't do. At least one of two fields is required. The first, `paths`, lists file paths on the browser executor's filesystem. The second, `document_ids`, references files the harness has staged, for deployments where the browser executor cannot read the caller's filesystem.